**Calico in `kind-quickstart.sh`**

`kind-quickstart.sh` is the script that runs the Kubernetes tier of the Claude Agent SDK hosting cookbook (anthropics/claude-cookbooks) on kind, a local Kubernetes cluster in Docker. Among its steps, it installs Calico. The reason is kindnet, kind's default CNI (network plugin), which doesn't enforce NetworkPolicy. According to the cookbook, enforcement is on by default on GKE, EKS, AKS or any Calico/Cilium cluster, and its check of the egress lockdown works there unchanged.